Use **Delete encryption key** in the Claude Console only for a customer-managed encryption key (CMEK) that no workspace depends on. The action deletes Claude's record of a key held in your key management service, and it is possible only while no workspace uses that key. Archived workspaces count as users of the key, so archiving doesn't clear the way. Deleting the record is final and can't be undone.